In some **Manual** mode sessions of Claude Desktop on 3P with Amazon Bedrock, the administrator's `builtinToolPolicy` rules on every shell command, because the main conversation neither requests the provider review used in version 19.39161.1 or later nor sends session details for it. This applies when the session runs on an earlier model: Claude Sonnet 4 or 4.5, Claude Opus 4 or 4.1, or any Claude 3 model, 3.5 and 3.7 included.